**When a customer's stored tokens become refreshable again**

Some refresh outcomes release a Linked billing connection for the next scheduled run and others freeze it. With Anthropic's Python sample for the Claude Platform OAuth beta, a connection is released if the opening request couldn't connect, if that request was refused in a way that preserves the refresh token, or if fresh tokens were obtained and stored. It remains frozen after an unrecovered lost answer, an `invalid_grant` error, or a write that never succeeded. In the success case no explicit reset is needed: a newly built `ConnectionTokens` starts with `hold_reason` as None and False in `on_hold`.

```python
if response.status_code != 200:
    # A refusal that keeps the refresh token, so take the hold off.
    save_tokens(connection_id, tokens)
    response.raise_for_status()
```